`tools` → `system` → `messages` is the order of levels in the Claude API prompt cache. A change invalidates the level where it happens and every level that follows.

- Modifying tool definitions invalidates the entire cache: tools, system and messages.
- Toggling web search invalidates the system and messages caches.
- Toggling citations also invalidates the system and messages caches.

Tool definitions have the widest effect because they come first in the prefix.